A team that wants its Claude Messages API requests served ahead of all other traffic needs a capacity commitment to get that treatment, and it cannot buy a new one today. The treatment in question is Priority Tier, part of the legacy service tiers feature. Access is limited to organizations that already have a Priority Tier commitment, and it lasts until their contract ends. For guaranteed capacity, Anthropic points customers to its sales team.